One workspace membership of a service account is represented in the Claude API by an object whose `type` is `"service_account_workspace_member"`. In the example response, that object also carries `workspace_id`, `workspace_role`, `service_account_id`, `implicit` and `created_by_actor_id`. Objects of this kind are named `BetaServiceAccountWorkspaceMember`, and they fill the `data` array returned by the beta List Workspaces For Service Account endpoint (`GET /v1/organizations/service_accounts/{service_account_id}/workspaces`). Next to the array sits `next_page`, which holds a cursor string or null.